Lucía freelances on websites for many clients and uses Claude Code inside VS Code. Her list of conversations has grown long with work she finished weeks ago, and she would rather not tidy it by hand.

Claude Code 2.1.265 added automatic archiving to VS Code for sessions that have been inactive for a set period. The period is controlled by a new setting named "Archive inactive sessions", and its default is 14 days. With the default left alone, a client session that Lucía hasn't touched for two weeks is archived without any action from her. If her projects often pause for longer than that, she can set a different period in "Archive inactive sessions". This addition was made for VS Code specifically.